The binder-gauntlet skill from Anthropic's anthropics/life-sciences repository tells Claude to write into a working folder in the user's directory, for example `gauntlet/<target>/` with one sub-folder per round, and never into the skill's own folder. It also covers clusters. Where GPU work is dispatched as Kubernetes or Slurm jobs, every structure-prediction run in Part A, the binding validation, goes out as a batch job, controls included. Part B (the developability profile), the superpositions and the write-up stay in the session.